After an organization successfully turns on the Compliance API with `POST /v1/organizations/compliance_settings` (Update Compliance Settings, a beta endpoint of the Claude API), the reply has status 200 and a JSON body such as this one:

```json
{"state": {"type": "enabled"}, "type": "compliance_settings", "access_transparency": {"type": "disabled"}}
```

The sample body contains three top-level fields: `state`, `type` and `access_transparency`. This return value is called a `BetaComplianceSettings` object.